**Q: Claude's bash tool runs in a sandbox on Anthropic's side, right? So it's fine to wire up on my laptop under my admin account?**

That's a misunderstanding. The bash tool in the Claude API (`bash_20250124`) is a client tool: Claude doesn't run commands itself. It names a command, and your application runs whatever was requested in a bash session that you own. Treat each of those commands as untrusted input.

Put the session in an isolated environment, such as a container or a virtual machine, and run it as the least-privileged user that can do the work. Command validation is worth adding on top, but isolation is the real control.